# Design note: sending a click position to a Claude Code backdrop shader

**Goal.** A Claude Code mod should draw something at the spot where the user last clicked on the Desktop app's Code tab backdrop. The mod uses the `Shader` element (Claude Code v2.1.326 or later), which draws GPU-computed colors over an `Svg`.

**Channel.** Numbers travel from the mod's JavaScript to the shader through the `values` prop. The shader file declares each with a range, up to eight in total, so the position takes two:

```typescript
const { x, y } = values({ x: [0, 1], y: [0, 1] })
```

**Coordinates.** The `ui.pointer` event reports `e.x` and `e.y` between `0` and `1`, measured from the top left. The shader's `pixel.uv` shares the scale but begins at the bottom left, so the mod flips the vertical value.

```javascript
const STILL =
  '<svg xmlns="http://www.w3.org/2000/svg" viewBox="0 0 1 1" preserveAspectRatio="none">' +
  '<rect width="1" height="1" fill="#1a3a9c"/></svg>'
let x = 0.5
let y = 0.5

export function register(on) {
  on('session.start', async ($, e, next) => {
    await $.theme.set({ backdrop: { scene: 'glow' }, overrideColorScheme: 'dark' })
    return next(e)
  })
  on('ui.render', { component: 'Backdrop' }, async ($, e, next) => {
    if (e.props.plugin !== $.plugin.name || e.props.scene !== 'glow') return next(e)
    const { Shader, Svg } = $.ui.resolve(e)
    return Shader({
      module: './glow.ts',
      values: { x, y },
      children: [Svg({ source: STILL, alt: 'A dark blue background' })],
    })
  })
  on('ui.pointer', async ($, e, next) => {
    x = e.x
    y = 1 - e.y
    $.ui.invalidate('ui.render')
    return next(e)
  })
}
```

**Redraw.** Assigning the variables isn't enough. `$.ui.invalidate('ui.render')` is what sends the new numbers.

**Guard.** The `Backdrop` hook runs for the backdrop of every mod, so it checks the plugin name and the scene and passes on anything else.

**Limits.** The event arrives only for a mod that has set the theme, on backdrop the app doesn't cover, and no more than twice a second.